**`ServerToolUseBlock`**

`ServerToolUseBlock` is one of the block types that appear in a Claude API response when Claude uses its built-in web search tool. It shows the exact search query that Claude used. A developer can read this block to see precisely what Claude searched for, for example the query "best exercises building leg muscle strength scientific research". The results of the search are not in this block; they come in a `WebSearchToolResultBlock`.